**Q: Section order in a /deposition-prep outline?**

There are five numbered sections in the template used by the `/deposition-prep` skill (litigation-legal plugin, Anthropic's claude-for-legal repository), in this order:

1. I. Background
2. II. A good-fact topic, covering a fact the deposing side wants to establish
3. III. A bad-fact topic, covering a fact that hurts the deposing side
4. IV. Impeachment material, used if needed
5. V. The pivot fact sequence, aimed at the thing the case turns on

After section V come three unnumbered parts: an exhibit list, a marker discipline section describing the inline flags, and notes for the attorney.